The Informatica plugin's listing in the Claude marketplace names four uses, each paired with an example prompt. Under the heading "You can use Informatica to:", they appear as "Find governed data," "Check sensitivity before querying," "Look up glossary terms" and "Get safe-usage guidance." The plugin provides governed catalog discovery for Informatica Intelligent Data Management Cloud.